# Self-test: five proposed fixes for async tool errors

Each item proposes a fix for a Claude Messages API request with async tools, where a call can get a running result (`status: "running"`) followed by late results. Decide whether the fix is sound, then read the answer.

**1. "The call is over, so I'll leave its custom tool's definition out and drop the late result."**
Unsound. The running result needs the definition as well. Put the definition back and keep it in every later request, even after the call has ended.

**2. "The advisor tool's model doesn't support async tools, so removing the tool is risk-free."**
Removal does address `cannot be used as an advisor in a request that uses async tools`, as does setting its `model` to a supporting advisor model. Neither is risk-free: with thinking blocks in `messages`, both can fail the prefix check, and removal has additional conditions.

**3. "Claude's code called my tool, and the job needs 20 minutes. I'll reply when it's done."**
Unsound. In programmatic tool calling the code waits about 4 minutes. Send one final result within that time stating that the work continues. Claude can fetch the output through a later call, such as one to a status tool.

**4. "For future calls, I'll leave `allowed_callers` off that slow tool."**
Sound. Omitting the field, or setting it to `["direct"]`, has Claude call the tool directly, and direct calls can be async.

**5. "I removed `tool_reference` blocks from a late result and will send it empty."**
Unsound. If the late result ends the call, add short text saying how it ended. If it's a progress update with nothing left, remove the result, and if the `user` message is then empty, skip the request and send the next result when it's ready.